# Troubleshooting credentials after upgrading the Anthropic C# SDK to v13

Version 13 of the `Anthropic` package uses Claude API version `2026-10-21`. These symptoms come from its credential rules.

**A wrong profile name now fails on the first request, not in the constructor.** A client that was given no credential searches the environment when it is first used. An `ANTHROPIC_PROFILE` that names a nonexistent profile therefore throws from the first call. Move any error handling for that case from construction to the request.

**A warning appears once on stderr, and the token isn't used.** Both `ANTHROPIC_API_KEY` and `ANTHROPIC_AUTH_TOKEN` are set. With no credential in code, the first match wins: `ANTHROPIC_API_KEY`, `ANTHROPIC_AUTH_TOKEN`, `ANTHROPIC_PROFILE`, the workload identity federation variables, then the active profile on disk. An empty key or token variable is treated as unset.

**Credential environment variables seem to be ignored.** The code passes a credential, and that switches off the lookup of credential variables and on-disk profiles:

```csharp
AnthropicClient client = new() { AuthToken = token };
```

**A named profile wins over the key in the environment.** This is intended. `AnthropicCredentials.Resolve(profile: "name")` now returns the named profile's credentials even if `ANTHROPIC_API_KEY` or `ANTHROPIC_AUTH_TOKEN` is set.

**A key set through `WithOptions` has no effect on a cloud client.** The Bedrock, Bedrock Mantle, Foundry, Google Cloud and AWS clients, along with `AnthropicVertexClient`, settle their authentication at build time. Their releases that depend on v13 disregard an `ApiKey` or `AuthToken` supplied through `WithOptions`. For `AnthropicAwsClient`, construct a fresh client and put the other key in the `ApiKey` of its `AwsClientOptions`.